Construction projects open and close constantly, and a contractor's site-management app knows who is on each job. Its developer wants the crews mirrored in the company's Claude Enterprise organization without anyone retyping names.

Groups in the Admin API fit this. With an Enterprise Admin API key that has the `write:rbac_groups` scope, the app can create a group when a project starts, rename it when the project name changes, add or remove members as crews rotate, and delete it at handover. Reading groups is a separate scope, `read:rbac_groups`.

Groups provisioned by the company's identity provider are the exception. They carry `source_type: "scim"`, and the identity provider owns both their name and their membership, so the API cannot change them. The sync should check `source_type` and leave `scim` groups alone. These endpoints exist only for Claude Enterprise, not Claude Console.